**Preparing for procurement sign-off**

Before procurement signs off on a purchase, a team may need a breakdown of total cost of ownership (TCO) and a set of points to negotiate. It may also be weighing a new vendor's proposal, choosing between renewing and replacing an existing contract, or setting two vendors next to each other. Anthropic's Operations plugin, in the GitHub repository anthropics/knowledge-work-plugins, covers all four of these jobs with one skill, `/vendor-review`.